A developer's ticket-triage agent trims old tool output a little on every turn. The context stays small, but the history keeps changing, and he sees few prompt cache reads.

Jagged compaction is the timing pattern for this kind of client-side pruning in Claude API agent loops. Bulky tool results are allowed to build up and are then dropped in a single pass, so the message array stays byte-identical between prunes. Task boundaries are a natural moment: the Claude Cookbook's example prunes only when the agent moves from one insurance claim to the next, and this developer can prune between tickets.

Each boundary prune costs one cold cache miss, after which cache reads pick back up. On models that run a preserved thinking check, collapsing an earlier tool result invalidates the thinking blocks after it, so he must drop those blocks or use server-side edits instead.